ACH bank transfer on a self-serve Claude Enterprise plan covers two kinds of charges: subscription invoices and credit purchases. Credits are what self-serve organizations buy upfront to pay for usage, which isn't included in the seat fee. Credits purchased with ACH come with a timing condition, because Anthropic doesn't add them to the account until the payment settles.